Where data sent through Claude Team and Enterprise plans is kept

Asking whether data sent to Claude on a Team or Enterprise plan can be deleted involves two things. One is the history shown in the product, from which a user can remove a chat by deleting it. The other is retention in Anthropic's backend systems, where data is also kept. Anthropic explains this backend retention in its own guidance, apart from the explanation of deleting chats.